**Field notes: putting biological questions to data with Claude**

Four items on Anthropic's Claude for Life Science Teams page concern the step between a scientific question and work on data.

**Translation: Manifold.** Manifold says that building with Claude let it develop AI agents that bridge two spaces. Questions begin in the semantic space of scientists, and the agents translate them into execution in the technical space of specialized datasets and tools.

**Direct access: Axiom.** Axiom builds AI to predict drug toxicity. With the right MCP (Model Context Protocol) servers, it says, Claude agents can query databases and storage services directly, then interpret, transform and test correlations in the data. The agents help Axiom identify the data and features most useful for predicting clinical drug toxicity. Axiom also reports billions of tokens used in Claude Code, which writes many of its pull requests.

**Reasoning: EvolutionaryScale.** This company is building AI systems to model the living world. It says Anthropic's frontier models accelerate its ability to reason about complex biological data and translate it into scientific insight.

**A request in plain language: the scRNA-qc skill.** Anthropic's example prompt shows how a scientist might ask for quality control (QC) on single-cell data. It opens:

```
Use the scRNA-qc skill to perform QC and filtering on my raw_feature_matrix.h5 file.
```

The rest sets limits of min 200 genes per cell, max 6,000 genes per cell and max 15% mitochondrial content. It asks for a filtered h5ad file, a metrics CSV of cells retained versus filtered and an HTML QC report with UMAP visualization.